**Sign Out User endpoint (Claude API)**

Sign Out User is a Claude API endpoint that signs an organization member out of Claude everywhere while leaving them in the organization. It is called with the POST method:

```
POST /v1/organizations/users/{user_id}/sign_out
```

The path has a single parameter, `user_id`, a string holding the ID of the User to sign out. The endpoint is in beta for Claude Enterprise organizations, and each request has to carry the header `anthropic-beta: admin-user-sign-out-2026-10-08`.